**Q: Walk me through the round trip for my own tool in Claude Managed Agents. What comes in, what goes back, and is there anything to check in between? Backend is PHP.**

When the agent calls a custom tool, one that your code runs, the session emits an `agent.custom_tool_use` event. Before doing anything, read that event's `evaluated_permission`. If it is `ask`, the call must be confirmed before the tool runs. If it is `deny`, neither run the tool nor answer the call. For a call that may proceed, run the tool and reply with a `user.custom_tool_result` event:

```php
// $event is the agent.custom_tool_use event
$client->beta->sessions->events->send(
    $session->id,
    events: [[
        'type' => 'user.custom_tool_result',
        'customToolUseID' => $event->id,
        'content' => [['type' => 'text', 'text' => 'Invoice draft saved.']],
    ]],
);
```